A client of the email agent demo in anthropics/claude-agent-sdk-demos has to learn when a React component, such as a chart or table of stored data, should appear in the chat. Under the demo's UI State and Components Specification (a design spec, so planned behavior), the server tells it once the component instance is registered, sending the instance together with a session ID. That server-to-client WebSocket message has the type `component_instance` and this TypeScript shape:

```typescript
{ type: 'component_instance', instance: ComponentInstance, sessionId: string }
```